**`Failed to install Node.js and npm` in a Claude Code dev container build**

The message `Failed to install Node.js and npm` can stop a dev container build that uses the Claude Code Dev Container Feature, which installs Claude Code into the container. That feature installs Node.js itself when the base image does not provide it, and the error means this install failed. Add the Node feature to the `features` block in `devcontainer.json`, above the Claude Code feature, and rebuild:

```json
"features": {
  "ghcr.io/devcontainers/features/node:1": {},
  "ghcr.io/anthropics/devcontainer-features/claude-code:1.0": {}
}
```